**Questions and answers: solving testing problems with skill-creator**

Anthropic's March 2026 update to skill-creator, its tool for authors of Agent Skills, added features aimed at specific testing problems. Evals, mentioned below, are tests that check Claude does what the author expects for a given prompt.

**My evals take a long time. Can they run faster?**
Sequential runs can be slow. With multi-agent support, skill-creator spins up independent agents and runs the evals in parallel.

**Could one test run influence the next?**
In a sequential run, accumulating context can bleed between tests. Under multi-agent support, every agent works in a clean context and records its own token and timing metrics, so there is no cross-contamination.

**I edited my skill. How do I know the new version is better?**
Comparator agents handle A/B comparisons between two versions of a skill. They judge the outputs blind, without knowing which version produced which, so you can tell whether the change actually helped.

**Can I check whether the skill helps at all?**
Yes. The comparator agents can also compare a skill against no skill.

**My skill fires on the wrong requests, or never fires. What should I change?**
Look at the description. An overly broad one causes false triggers, and an overly narrow one means the skill never fires. Anthropic says precision here becomes critical as your skill count grows. Skill-creator checks the current description against sample prompts and proposes edits that reduce both false positives and false negatives.